# Code review: granting MCP access in a TypeScript Agent SDK app

**Change under review.** An agent built with the Claude Agent SDK for TypeScript listed its MCP (Model Context Protocol) tools but never called them. The author first tried `permissionMode: "acceptEdits"`, saw no improvement, and then submitted this line in the `query()` options:

```typescript
permissionMode: "bypassPermissions"
```

**Comment 1: the original symptom.** The Agent SDK requires explicit permission for MCP tools. Claude seeing a tool and being unable to call it is the expected result when nothing grants that permission.

**Comment 2: why the first attempt failed.** The `acceptEdits` mode auto-approves file edits and filesystem Bash commands. MCP tools fall outside it.

**Comment 3: why the second attempt is too wide.** The `bypassPermissions` mode does auto-approve MCP tools, but it switches off most other safety prompts too. This agent needs all of GitHub, one database tool and one Slack tool, so please list those in `allowedTools`:

```typescript
allowedTools: [
  "mcp__github__*",
  "mcp__db__query",
  "mcp__slack__send_message"
]
```

The wildcard grants the `github` server and nothing beyond it. The other two entries approve `query` from `db` and `send_message` from `slack` individually.

**Comment 4: a timing side effect.** Listing any of a server's tools in `allowedTools`, or in a `permissions.allow` rule in the `settings` option, makes it a *named server*. A single tool such as `mcp__github__list_issues` counts, and so does `mcp__github__*`. Naming matters for servers that come from a plugin or a settings file such as `.mcp.json`: where the first turn would otherwise not wait for a connecting server, it waits up to 2 seconds for a named one. Before Claude Code v2.1.284, naming had no influence on that wait.